**Q: Ruby's runner has no method that returns tool results. So by the time I could look, hasn't Claude already seen the failure?**

Not yet. With the beta tool runner in Claude's Ruby SDK, `runner.next_message` returns after this turn's tools have run and their results were appended as a user-role message. That message goes out only with the next request, so you can inspect `runner.params[:messages].last` in between. On an error block, raise to stop the loop, or log it and let Claude handle it. Exit when no message comes back or the stop reason isn't `:tool_use`.

```ruby
loop do
  message = runner.next_message
  break unless message

  last = runner.params[:messages].last
  if last && last[:role] == :user && last[:content].is_a?(Array)
    last[:content].each do |block|
      if block[:type] == :tool_result && block[:is_error]
        raise "Tool failed: #{block[:content]}"
      end
    end
  end

  break if message.stop_reason != :tool_use
end
```